Getting a comparison built on the criteria a user actually cares about depends on stating them in the request. Left without any, Claude Cowork selects reasonable ones, which may differ from what the user would have picked, according to Anthropic's product guide for Claude Cowork. The guide therefore recommends setting criteria at the start, as its vendor proposal prompt does by listing price, implementation timeline, what's included, what's extra, SLAs and references.